**Removing a group member from the shell**

To drop a User from an RBAC Group at the command line, set `RBAC_GROUP_ID`, `USER_ID` and `ANTHROPIC_API_KEY`, then send a `DELETE` request to `api.anthropic.com` with the key as a Bearer token in the `Authorization` header:

```bash
curl https://api.anthropic.com/v1/organizations/rbac_groups/$RBAC_GROUP_ID/members/$USER_ID \
    -X DELETE \
    -H 'anthropic-version: 2026-10-21' \
    -H "Authorization: Bearer $ANTHROPIC_API_KEY"
```

This command invokes Remove RBAC Group Member, a beta Claude API endpoint in the RBAC Groups API, which is offered only to Claude Enterprise organizations. It will not work for a group that an identity provider provisioned (source type `"scim"`).